A novelist has spent an hour outlining chapters with a writing app built on Claude Fable 5.2. Then she clicks "connect my notes," and the app must bring in the tools of an MCP server without discarding the reasoning Claude has built up.

Claude Fable 5.2 has preserved thinking, so altering the top-level `tools` mid-conversation can invalidate thinking and cause a 400 error. For a server attached late through the MCP connector, the app defines the server's `mcp_toolset` in a `tool_addition` block of a `role: "system"` message, appended at the end of the conversation and kept there.

One beta header is not enough for this request. It needs `inline-tools-2026-09-15`, and alongside it either `mcp-client-2026-09-15` or `mcp-client-2026-11-21`. Platform support for adding an MCP server mid-conversation should be checked first.